**If a workload has to run under ZDR, can MCP tunnels be part of it and still count as covered?**
*Also, where do I read about who sees what? I've used Claude Platform for a while but never tunnels.*

They can't be counted as covered. MCP tunnels on Claude Platform, which let Claude reach private Model Context Protocol (MCP) servers in your network, are a research preview and are not eligible for zero data retention (ZDR). For the data-flow boundary and subprocessor details, read the Security model part of the MCP tunnels on Claude Platform page. In short, Cloudflare supplies the outbound transport and acts as a subprocessor for the preview. It can't read MCP request or response payloads, but it receives connection metadata: the egress IP and a host fingerprint of the machine running cloudflared (Cloudflare's tunnel connector), connection timing and byte volume, and your tunnel's `*.tunnel.anthropic.com` subdomain.